Mounting a repository and calling GitHub's MCP (Model Context Protocol) server are authenticated in different places on a Claude Managed Agents (beta) session. The mount carries its token on the resource entry itself, under the key `authorization_token` of the `github_repository` array. The MCP server's credential is stored in a vault, the platform's credential store, and a PHP call to `$client->beta->sessions->create` brings that vault in by listing its ID in `vaultIDs`.